**SigV4 signing for List Memory Versions on Claude Platform on AWS**

AWS SigV4 request signing authenticates a curl call to the beta List Memory Versions endpoint, which lists a memory store's version history, on Claude Platform on AWS. Three options supply it: `--aws-sigv4` with a string containing the region and `aws-external-anthropic`, `--user` with the access key ID and secret access key joined by a colon, and an `x-amz-security-token` header with the session token.

```bash
--aws-sigv4 "aws:amz:$AWS_REGION:aws-external-anthropic" \
--user "$AWS_ACCESS_KEY_ID:$AWS_SECRET_ACCESS_KEY" \
-H "x-amz-security-token: $AWS_SESSION_TOKEN"
```